**Q: What's the retention story on Claude Platform on AWS? I figured AWS would set the policy, and that zero retention would be a toggle covering every model.**

Neither guess is right. Claude Platform on AWS follows the same data retention policy as the first-party Claude API. Zero Data Retention (ZDR) is available on request, and you enable it for your organization by contacting your Anthropic account representative.

A ZDR arrangement also might not apply to all models. A group called Covered Models, which includes Claude Opus 5.6, requires 30-day data retention unless your organization qualifies to use those models under ZDR. The same account representative can tell you whether you qualify.